**`get_email_filter` and `delete_email_filter`**

`get_email_filter` and `delete_email_filter` are the Zoom Mail API operations that act on one specific email filter. Each addresses the filter through the `{filterId}` segment at the end of the path. The first uses `GET` to retrieve the specified filter, and the second uses `DELETE` to remove it. The Mail reference in the Zoom plugin's rest-api skill (anthropics/knowledge-work-plugins) lists them under the Settings.Filters tag.

```
GET    /emails/mailboxes/{email}/settings/filters/{filterId}   # get_email_filter
DELETE /emails/mailboxes/{email}/settings/filters/{filterId}   # delete_email_filter
```